Wine labels are small, so a vineyard's copywriting tool steers Claude by ending every request with an assistant turn that holds just the words "Tasting notes:" and letting the model carry on from there. After the team switches to a newer model, every call fails.

That trailing, partly written assistant message is called a prefill. Claude 4.6 and later models do not support it, and neither does Claude Mythos Preview. Send any of them a request whose last message is a prefilled assistant turn, and the Claude API answers with HTTP 400 and this body:

```json
{
  "type": "error",
  "error": {
    "type": "invalid_request_error",
    "message": "This model does not support assistant message prefill. The conversation must end with a user message."
  }
}
```

The message names the fix. The vineyard's tool has to drop its "Tasting notes:" turn so that a user message comes last.